`input_tokens_per_minute` and `input_tokens_per_minute_cache_aware` are two limiter types accepted by the Claude API's Set Workspace Rate Limits endpoint, and they differ in how they treat cache reads. The first counts every input token, including those read from the cache. The cache-aware type does not count cache reads. On current models, the organization's input-token limit usually has the `input_tokens_per_minute_cache_aware` type.